**Q: I'm new to having Claude do things in a browser for me. Let me check that I understand: if I type my PIN into Claude's secure form, the browser puts it into the website for me?**

Yes, that is how it works. Claude's secure form is a place to enter PINs and API keys during a browser task instead of the chat. Once you have typed the PIN or API key into the form, the browser fills it in on the page. Anthropic described this sequence in the Claude changelog entry of Dec 18, 2026, which covers the built-in browser in Claude Cowork, Claude in Chrome, and the cloud browser.